**Q: My Python app on the Claude API already has a working tool loop with one tool. What do I change to add a second one?**

Very little, provided the core tool-handling infrastructure is in place. The Claude Academy course "Building with the Claude API" builds that infrastructure from two Python functions: `run_conversation`, the conversation loop that sends requests to Claude, and `run_tool`, the router that executes whichever tool Claude asked for. With both in place, each new tool takes four steps:

1. Create the tool function implementation.
2. Define the tool schema.
3. Add the schema to the tools list in `run_conversation`.
4. Add a case for the tool in `run_tool`.

Step 3 tells Claude that the tool is available, and step 4 lets your code run it when Claude requests it.